Most comments on a gardening forum are fine, so a moderation tool built on the Claude API mostly answers "allow." Its developer wonders whether her scoring code would notice a system that did no thinking at all.

A null baseline answers that question. It is a deliberately worthless stand-in for the model, and it takes one of three forms: empty output, a constant answer, or the majority class, which here means "allow" for every comment. She runs it through the whole eval pipeline before the first full pass. The null should fail. If it does not, the grader (the code or judge that assigns scores) is too lenient.

Its companion is the oracle run, which uses the reference answers or a variant that should score near 100%. The two runs together take minutes and catch most wiring bugs before they cost a full pass.